**Why many connector calls are neither read nor write**

The MCP spec does not require tools to carry a read-only annotation, and active connector access controls cause the annotation to be discarded. Claude Enterprise organizations therefore commonly see tool calls that fall in neither the read bucket nor the write bucket of their connector analytics. Checking the size of that remainder tells an analyst what share of a day's classified activity the read/write split really describes. The remainder is reported as `unclassified_call_count` by the Claude API's `GET /v1/organizations/analytics/connectors`, which takes an API key with the `read:analytics` scope.